**Checking a discount hour by hour**

Comparing discounted cost with list-price cost for each hour of a day is possible on the cost endpoint of Claude's Usage and Cost Analytics API (beta). Unlike the legacy cost report, it supports `1h` and `1m` buckets and all filters, counts `requests` (except when split by cost or token type), and names the real `service_tier` rather than just `standard` or `batch`. Parsers should expect six decimals, so `"123.45"` arrives as `"123.450000"`. Discounted cost is `amount`, and the new list-price field is `list_amount`.